A landscape photographer is planning a shoot in an unfamiliar valley. She needs routes near her lodging, a look at one path a friend mentioned by name, and some idea of the weather, so she checks what a trail plugin for Claude can do.

The AllTrails plugin, listed in the Claude marketplace, provides five tools:

- `find_trails_near_location`
- `get_trail_weather_overview`
- `find_trails_within_bounds`
- `search_trails_by_name`
- `get_trail_details`

Going by their names, three of the tools locate trails: near a location, within bounds, or by name. The other two return information about a trail, namely its details and a weather overview. Her lodging points to `find_trails_near_location`, the friend's tip to `search_trails_by_name`, and the weather question to `get_trail_weather_overview`. The plugin is added through the "Add to Claude" link on its marketplace page.